**Q: Claude Tag already does my daily meeting prep in a DM. What I still miss are deadlines creeping up and conversations I left hanging. Can it warn me at the start of the week?**

Yes. Add a second routine in the same direct message (DM). A routine is something you describe to Claude once, with when to post and what to include. For this one, Claude reads your calendar, deadlines and open threads on Monday morning, then says which items are at risk and why.

You might write: "Every Monday morning, list my deadlines and open threads, and tell me which are at risk and why." The post appears in the DM, which only you can read, and Claude sends nothing for you.